**I'm new to MCP. Aren't tool calls the only slow thing? Why did the tasks proposal bother with other kinds of requests?**

Tool calls aren't alone in being slow, and that was the first reason SEP-1686, the Model Context Protocol proposal created 2025-10-20, turned down an async design limited to tools. It named three other cases. Reading a resource can be expensive. A prompt can need complex processing. A sampling request may involve a lengthy interaction with the user.

Giving each of those request types its own async pattern would have fragmented the protocol and produced inconsistent implementations. The proposal instead defined one task primitive, a way to call now and fetch the result later, that can be attached to any request. The SEP is preserved as a historical record of an experimental feature.